**`memver_...` IDs in Claude Managed Agents**

An ID that begins with `memver_` identifies a memory version in Claude Managed Agents (beta). Memory stores are workspace-scoped persistent memory that survives across sessions, and each memory is a text document inside a store. Every mutation of a memory is recorded as a memory version: a snapshot that is immutable. Together, these versions form the audit and rollback surface for the store. They live under `/v1/memory_stores/{memory_store_id}/memory_versions`, and requests to memory store endpoints use the `anthropic-beta: agent-memory-2026-07-22` header.